A review session with Claude Opus 5.6 is underway when the team decides that all suggestions need type annotations. The goal is to add that rule while earlier turns stay unchanged and cacheable. In the Anthropic Python SDK, the pattern passes `cache_control={"type": "ephemeral"}` for automatic prompt caching, leaves `system` alone, and ends `messages` with a mid-conversation system message.

```python
history = [
    {"role": "user", "content": "Review process() in utils.py."},
    {"role": "assistant", "content": "Consider a generator for large inputs."},
    {"role": "user", "content": "Now review the calling code."},
]

response = anthropic.Anthropic().messages.create(
    model="claude-opus-5-6",
    max_tokens=1024,
    cache_control={"type": "ephemeral"},
    system="You are a code review assistant. Be concise.",
    messages=history + [
        {"role": "system", "content": "From now on, every suggestion must include explicit type annotations."}
    ],
)
```